**Q: Kai is a chatbot for security analysts, right?**

It isn't. Kai is a cybersecurity company with an AI-native platform for autonomous defense, and its co-founder and CTO, Damiano Bolzoni, drew this distinction himself. "We implemented Claude, and LLMs in general, as a fully autonomous system rather than as a chatbot," he said in the Kai case study on claude.com. He also described what the approach made possible for large language models (LLMs) at Kai: "That allowed us to use LLMs in sensitive and complex workflows while keeping control, auditability, and reliability."